# Worked example: standing up a Claude Code runner without the Owner role

Priya is an engineer at a company on the Enterprise plan. She is asked to try a self-hosted environment, the public beta (Team and Enterprise plans) that runs Claude Code cloud sessions on the company's own infrastructure through runner processes it deploys. She isn't an Owner of the claude.ai organization; Marcus is.

**Scope.** They agree on the minimum that works: one runner on one host, running one test session. The tasks split by surface. Creating the environment, checking status and routing a session take place on claude.ai, and everything the runner does takes place in a terminal on the host.

**Marcus's part.** He creates the environment and passes its secret to Priya. He also turns on the GitHub connector at https://claude.ai/admin-settings/connectors. That setting alone doesn't let anyone pick github.com repositories when starting a session: each developer, Priya included, needs their own GitHub connection as well.

**Priya's part.** She considers the guided setup:

```bash
claude self-hosted-runner setup
```

It needs an Owner sign-in, so she follows the manual steps, which are the right path when an Owner has created the environment and handed over its secret. They would also be the right path on a host where an interactive session isn't possible. None of the runner or terminal steps asks for a claude.ai role. Where a step says to check status in the admin UI, she reads the runner's log lines, which give the same signal.

**Afterward.** The test session runs on her host. She holds off on connecting real repositories or internal systems until the team has worked through production hardening: security posture, egress control, git credentials and orchestration.